Default Attack Surface Reduction, in Anthropic's Claude Security plugin for Claude Code, has Claude build two inventories during its baseline step. The first lists entry points: network listeners and their pre-auth message handlers, entry files, exposed endpoints, and any bundled tools. The second records, by reading, what a default install actually uses. The gap between "reachable by default" and "used by default" is the stage's candidate set.